**File counts through the Microsoft 365 connector**

The Microsoft 365 connector in Claude Desktop (Claude for Government) lets Claude read and search OneDrive and SharePoint files, but a folder's reported file count can be wrong. That happens when Claude estimated the number or took it from a search, since search results can include files outside the folder. The fix is for the member to ask Claude to open the folder and list every file as a numbered list, without using search results.